**Q: Doesn't a support bot built on Claude have to start from zero in every conversation?**

Not if you build it with Claude's memory and context management. A customer support bot set up that way can learn user preferences and communication style, remember common issues along with their solutions, and build a product knowledge base from its interactions. Cross-conversation learning comes from the memory tool (`memory_20250818`), a client-side, file-based system under `/memories` where Claude writes down what it learns. Context editing, which manages context automatically, keeps long conversations manageable. In the Claude Cookbook notebook on memory and context management (published May 22, 2025), the models listed for this use case are Claude Opus 4.1 (`claude-opus-4-1`) and Claude Sonnet 4.6 (`claude-sonnet-4-6`).